# Who handles what: Anthropic and your application in browser use

With the browser use tool (`browser_toolset_20260801`, stable, for models such as `claude-opus-5-6` and `claude-haiku-5-5`), Claude decides which browser actions to request and your executor, the code around your own browser automation, performs them. The safeguards split along that line.

| Concern | Anthropic and the Claude API | Your application |
| --- | --- | --- |
| Prompt injection (manipulative page text) | Trains the model to resist it and runs classifiers over what the browser returns, such as page text or screenshots | Keeps isolation, an allowlist, URL checks, and human confirmation, which still matter |
| URLs | Does no filtering and cannot reject one | Parses each URL in the `navigate` handler |
| Call inputs | States bounds and output conventions to Claude without enforcing them | Validates inputs, including coordinates against the viewport, and applies the conventions |
| Page content | Receives only the tool results you return | Chooses what to return |
| Network identity | Does not run the browser | Is what visited sites see |
| End users | | Explains the risks and obtains consent before enabling the feature |

**URLs in detail.** The handler accepts `"back"`, `"forward"`, and `"reload"`, assumes `https://` when no scheme is given, and returns an error result for anything other than `http` or `https`, such as `file:`, `data:`, `chrome:`, or `javascript:`. Use a URL parser for this test, not a string prefix.

**Inputs in detail.** Each `input` contains exactly that action's listed parameters, and an omitted optional `tab_id` means the active tab.

**Classifiers in detail.** Scanning is automatic. A flagged result steers the model to verify that the instruction really came from you before acting. That behavior doesn't suit every use case, for example one without a human in the loop. Opting out goes through support at https://support.claude.com/en/.